Before letting an Anthropic SDK run tools automatically, check the model ID. The supported IDs are `claude-haiku-4-5-20251001`, `claude-haiku-5-5`, `claude-sonnet-4-6`, `claude-sonnet-5`, `claude-sonnet-5-5`, `claude-sonnet-5-6`, `claude-opus-4-5-20251101`, `claude-opus-4-6`, `claude-opus-4-7`, `claude-opus-4-8`, `claude-opus-5`, `claude-opus-5-5`, `claude-opus-5-6`, `claude-mythos-preview`, `claude-mythos-5`, `claude-mythos-5-1`, `claude-mythos-5-2`, `claude-fable-5`, `claude-fable-5-1`, and `claude-fable-5-2`. Any of these works with the tool runner, the beta SDK feature that handles the agentic loop, error wrapping, and type safety.